**Q: Isn't the Claude Code CLI just bundled JavaScript? I noticed it launching a binary.**

Bundled JavaScript was the earlier design. Claude Code 2.1.113, released on April 17, 2026, changed the CLI so that it spawns a native Claude Code binary instead. That binary was delivered through a per-platform optional dependency, meaning a dependency specific to the platform where Claude Code is installed.

A native binary starting up when you run `claude` is consistent with that change and isn't a sign of a faulty installation. To see whether your copy is 2.1.113 or newer, run:

```bash
claude --version
```